Python's `split` method is how the Claude Cookbook's Text to SQL guide (September 23, 2024) extracts a SQL query from Claude's XML-tagged response. The prompt asks for the query inside `<sql>` tags. The code splits on the opening tag, keeps what follows, splits on the closing tag, keeps what precedes it, and strips surrounding whitespace. The guide's `run_sql` helper then executes the extracted text against the SQLite database.

```python
sql = result.split("<sql>")[1].split("</sql>")[0].strip()
query_result = run_sql(sql)
```